**Effort levels missing from the Claude Code picker at work**

*On my company's Enterprise plan, the `/effort` picker in Claude Code shows fewer levels than I expected. Can I get around that with the launch flag?*

Your admin may have capped it, and the flag won't bypass a cap. On Enterprise plans, an admin can set a maximum effort level per model. Effort determines how many resources the model spends on a task, and the cap limits whatever level any other method would set. Levels above the cap do not appear in the `/effort` picker. If you request a higher level with `/effort` or with `--effort`, Claude Code runs at the cap and tells you that it has done so.